# Matching an MCP topic to its working group

Topics in the Model Context Protocol (MCP) map to fifteen active working groups. Interactive interfaces go to Apps, tool results to Core Primitives, file inputs to File Uploads, and filesystem semantics to Filesystems. Community processes belong to Governance and shared automation to Infrastructure. The inspector is handled by Inspector V2, intercepting context operations by Interceptors, and organizing primitives by Progressive Disclosure. Server metadata sits with Registry, the official SDKs with SDK, and server discovery with Server Card. Agent skills fall to Skills Over MCP, state change notifications to Tasks and Events, and transport bindings to Transports.